`@Suppress("RuleId")` is the way the anthropics/anthropic-sdk-java repository marks a permanent, intentional exemption from a detekt finding. The annotation is placed at the declaration, with `RuleId` standing for the ID of the rule being suppressed. A reflection contract is one example of such an exemption. Because the annotation sits on the declaration itself, the reason stays next to the code.

```kotlin
@Suppress("RuleId")
```